# Code review: a shell script that lists agent versions on Amazon Bedrock

A teammate submitted this script to fetch the versions of a Managed Agents agent from the beta List Agent Versions endpoint of the Claude API on Amazon Bedrock:

```bash
curl "https://bedrock.$AWS_REGION.amazonaws.com/anthropic/v1/agents/$AGENT_ID/versions?limit=250" \
    --user "$AWS_ACCESS_KEY_ID:$AWS_SECRET_ACCESS_KEY"
```

**Comment 1: the page size is out of range.** `limit` sets the maximum number of results per page, and its ceiling is 100. Choose a value up to 100, or drop the parameter and accept the default of 20.

**Comment 2: the request is not signed.** Anthropic's example call authenticates with AWS SigV4 signing. Alongside `--user`, it passes `--aws-sigv4 "aws:amz:$AWS_REGION:bedrock"` and sends the session token as `x-amz-security-token: $AWS_SESSION_TOKEN`. The script has the credentials but lacks those two lines.

**Comment 3: the Anthropic headers are missing (not blocking).** Both `anthropic-version` (a string) and `anthropic-beta` (an array of `AnthropicBeta` values) are optional on this endpoint. Anthropic's example sends `2026-10-21` for the first and `managed-agents-2026-04-01` for the second, and I suggest matching it.

**Suggested version,** which uses the default page size:

```bash
curl https://bedrock.$AWS_REGION.amazonaws.com/anthropic/v1/agents/$AGENT_ID/versions \
    -H 'anthropic-version: 2026-10-21' \
    -H 'anthropic-beta: managed-agents-2026-04-01' \
    --aws-sigv4 "aws:amz:$AWS_REGION:bedrock" \
    --user "$AWS_ACCESS_KEY_ID:$AWS_SECRET_ACCESS_KEY" \
    -H "x-amz-security-token: $AWS_SESSION_TOKEN"
```

The host and path in the submitted script were already correct and are unchanged.